Back from two weeks of leave, a general counsel wants to know whether regulators published anything important while he was away. He has no wish to reread items he already saw or wade through minor notices.

He can run `/reg-feed-watcher` in Claude Cowork. This skill, part of the Regulatory Legal plugin, checks regulatory feeds at the moment it is run and reports what has appeared since the last check. The report is filtered by his materiality threshold, meaning the level of significance an item must reach to be worth his attention. The plugin learns that threshold through its `/cold-start-interview` skill. To use `/reg-feed-watcher`, he needs the Regulatory Legal plugin added, which may not be possible yet if an admin manages plugins for his organization.